A startup founder is handed a one-directional NDA ahead of talks with a possible investor and wants a quick read on whether to sign.

The nda-review skill in Anthropic's commercial-legal plugin (anthropics/claude-for-legal) has a one-way NDA questionnaire for unilateral agreements, where one party discloses and the other only receives. It asks three things. The first is whether the user is the only party disclosing confidential information, with the other side sharing nothing back. The second is whether this is a limited, specific disclosure, such as sharing technology with a vendor who will work on it but not share theirs. The third is whether the NDA relates to M&A, employment or investment.

A yes to the third question ends the triage. The instruction is to stop and route to Legal, because the skill is for commercial MNDAs only. The founder's investment talks fall under that stop.